**We mostly buy AI tools from vendors, so I figured the ai-governance-legal plugin would just label our company a "deployer" under the EU AI Act. Is that how it works?**

It doesn't assign a company-wide label. According to the plugin's cold-start-interview skill, if your jurisdiction footprint includes the EU, the EU AI Act role and risk tier are assessed for each AI system separately. The roles it lists are provider, deployer, importer, distributor, authorized representative and product manufacturer. One company might be the deployer of one system and the provider of another. For that reason the skill sets up a system inventory in place of a single company-level role. You may well be a deployer for the tools you buy, but that is recorded system by system.